A platform with 25 customers can't put all of their user profile IDs into one filtered lookup of Enterprise Frontier Safeguards (EFS) buckets, because the cap is 10 IDs. Those IDs have the form `uprof_011CZkZCu8hGbp5mYRQgUmz9`. To match storage that the platform itself holds, it passes an empty entry in place of an ID. Both behaviors belong to the `user_profile_ids[]` filter of the Admin API endpoint `GET /v1/organizations/external_storage`.